`/claude-api build-eval` builds an eval for a project that has none. In latency work on a Claude API application, the eval is what shows whether quality held after a change. A change counts as a win only when the eval shows quality held and a measurement shows the wait fell on that workload.

```
/claude-api build-eval
```